A design manager is tired of pasting the company style guide into each request, and of receiving labels too long for the buttons in the mockups. He wonders whether Claude can look these things up itself.

The ux-copy skill in Anthropic's Design plugin works standalone, and it has extra instructions for two kinds of connected tool. If a knowledge base is connected, the skill tells Claude to pull the team's brand voice guidelines and content style guide, and to check for existing copy patterns and terminology standards. If a design tool is connected, it tells Claude to view the screen context in Figma to understand the full user flow, and to check character limits and layout constraints from the design.

The knowledge base addresses his style guide problem and the design tool addresses label length. Each set of steps applies only when that connector is in place.